`next_page` is the opaque cursor for paginating the legacy Claude Enterprise report `GET /v1/organizations/analytics/user_usage_report` (scope `read:analytics`). While `has_more` is true, pass it as the `page` parameter and keep the other parameters unchanged. It is null when `has_more` is false. A cursor can expire after the underlying data refreshes; the request then returns HTTP 410 and pagination must restart from the first page. Below, `$NEXT_PAGE` holds the cursor from the previous response.

```bash
curl -G https://api.anthropic.com/v1/organizations/analytics/user_usage_report \
    -H "Authorization: Bearer $ANTHROPIC_API_KEY" \
    -d 'starting_at=2026-09-01T00:00:00Z' \
    -d "page=$NEXT_PAGE"
```